Enterprise Frontier Safeguards (EFS), in beta on Claude Models on Google Cloud (Anthropic managed), is open only to eligible organizations, and one that Anthropic hasn't approved must apply first. Use is limited to the organization's internal purposes unless Anthropic approves the company to offer EFS to its customers. Some Anthropic access programs can't be combined with EFS, but the Cyber Verification Program can.